**Stages in Airtree's adoption of Claude Cowork**

Jackie Vullinghs, Partner at the venture capital firm Airtree, described to Anthropic how the fund took up Claude Cowork, which brings Claude's agentic capabilities to non-technical knowledge work.

**Assessment.** Before use, Cowork went through an initial assessment by Airtree's IT Security, Risk and Compliance managers. The firm keeps a usage record for accountability.

**Onboarding.** Airtree's Data Lead built a one-hour course tailored to the firm's different functions.

**Publication.** Airtree released its internal Cowork onboarding course through its Open Source VC library so that any team could use it. Vullinghs said the library rests on a simple idea: "anything that helps founders shortcut company-building firsts is worth sharing openly."

**Uptake outside the firm.** At the time of the interview, Vullinghs reported 700-plus downloads. They came from individuals at startups, scaleups, other funds, legal firms and huge enterprise companies, which Vullinghs read as a reminder that wanting to get up to speed on these tools cuts across company stage, sector and roles.

**Plans.** Asked about untapped potential, Vullinghs said, "We are just scratching the surface." Airtree had planned an internal hackathon at which the team pitches Cowork workflows to build. Three ideas had come up so far:

- A portfolio snapshot portal would give anyone in the firm an instant read on a company's performance and key updates.
- A travel briefing tool would automatically compile everything a person needs to know about the meetings and events in an itinerary.
- Automated fund analysis reporting would capture movements across periods, explain what drove changes, and produce the summary reports needed for quarterly and half-yearly reviews.